**Q: I've spent years integrating REST and RPC services but have never touched an LLM. How should I think about letting Claude call into my backend?**

Treat tool use on the Claude API like any other typed interface you've integrated. The three steps are familiar: define the schema, handle the callback, and return a result. Because of that contract, the model behaves less like a text generator and more like a function you call.

What changes is the caller on the other side. It is a language model, and it chooses which of your functions to invoke based on the conversation. So for a customer lookup operation, you would describe its inputs in a schema, run the lookup when Claude requests it, and pass the output back, while Claude decides from the dialogue when that lookup is needed.